**What's the `shared/constant` package doing in my Go beta structs?**

*I hovered over a `Type` field after upgrading and didn't recognize its type.*

The Claude Go SDK v2 (API version `2026-10-21`) uses it for required fields that can hold just one value, as `TextBlockParam.Type` already did. In v1 such a field had an enum type and constant, like `BetaManagedAgentsTextBlockType` and `BetaManagedAgentsTextBlockTypeText`. Nearly all of them are the `Type` field of structs under `client.Beta`: Agents, Deployments, Deployment Runs, Dreams, Environments, Memory Stores, Sessions, User Profiles, and Vaults.

Optional fields are the exception. `BetaManagedAgentsBashToolConfigParams.Type`, for one, keeps its enum.